Effort level is one of two things to vary when tuning what a Claude agent costs, and the model is the other. The starting point for most workloads is Claude Opus 5.6. From there, try a lower effort level, or switch to a lower-cost model, either Claude Sonnet 5.6 or Claude Haiku 5.5. Judge each configuration by its cost per completed task.